Halfway through a budget workbook, Lena, a school district accountant, applies a Microsoft tag that her organization keeps Claude away from. The Claude pane beside the sheet looks unchanged, and she wonders whether the tag registered and whether the PDF she plans to attach gets inspected too.

Her organization uses sensitivity label blocking, an Enterprise plan feature that applies when she signs in with an account in the Claude organization. Claude for Excel, PowerPoint, and Word reads the Microsoft Purview sensitivity label from the document on her device. While the organization blocks at least one label, a label applied with the pane open takes effect when she returns to the pane or reloads it.

Labels are checked in the document she has open, and in current Office formats and PDF files she attaches. Her PDF is checked, and it is not uploaded if its label is blocked or unreadable.